Two scripts at a water utility write Claude plugin scan findings into one table, and the monthly totals list the same concern twice under slightly different spellings.

One script sends the `ce-plugins-2026-09-01` beta and the other does not. The Plugins API (Claude Enterprise organizations only) writes the `content_scan.reason` values for `warn` and `fail` results with underscores, as in `credential_exposure`. A request that sends that beta receives the same values with hyphens, as in `credential-exposure`. Normalizing in Python before storing merges the rows:

```python
def normalize(reason):
    return reason.replace("-", "_") if reason is not None else None
```

The totals also need a row for `other`. The API returns it for any concern outside the named values, including a concern newer than the documented list, so those plugins call for a human look at the files.